**Does adding a stronger reviewer rule out other tools?**

It does not. A Claude executor model can look up information on the web, get strategic guidance from a more capable model and invoke a developer-defined function, all in the same turn, and the guidance may shape its following tool choice. To set this up in the Messages API, place web search (`web_search_20250305`), each client-side custom tool and the beta advisor tool (`advisor_20260301`) together in one `tools` array.